**Q: One of my sleepy products suddenly looks like a hit this week. If I use the inventory planner in Anthropic's small-business plugin, is it set up to just tell me to buy a lot more?**

It is set up to check first. The inventory-planner skill has Claude compute two velocities, meaning units sold per day over the last 7 days and over the last 28 days. When those two rates disagree by more than 50%, the skill tells Claude to look at the underlying orders before recommending anything.

The reason is that a single large purchase can fake a trend. In the skill's example, one wholesale order of 40 units makes a slow item look like a bestseller for exactly one week, and "ordering into that spike is how a pallet gets bought."